A chemistry tutoring app runs an agent that looks up references and builds practice sets. During one session the turn ends because of a safety check by Anthropic, and the developer plans to interrupt the agent so its background work stops accruing runtime, as he does after a refusal.

The two situations differ in Claude Managed Agents (beta) with async tools, where scripts carry out the agent's tool calls. A refusal is a stop, and scripts stay open after it. A `session.error` event that ends the turn because of a safety check by Anthropic isn't a stop. At that error the server itself ends the thread's scripts and closes their calls. Each closed call gets a result with `is_error` set to `true`, such as `agent.tool_result` for a built-in tool or `agent.mcp_tool_result` for an MCP tool. His app should treat those calls as closed and stop waiting for their output.